**An invalid network declaration blocks new gateway sign-ins**

A malformed network entry in administrator-deployed managed settings can stop Claude Code from accepting any new Claude apps gateway sign-in on a machine. The repair belongs in the managed settings source that the organization deploys: fix the entry the error identifies, and have the developer rerun `/login`. You can recognize this case by the start of the error text, `gatewayInternalNetworks in managed settings`, which goes on to name the validation rule the value violates.